**What an MCP prompt's docstring should say**

The docstring of an MCP prompt function should tell people how to write each argument value. In the MCP Python SDK this triple-quoted text becomes the description of the prompt, a saved message on an MCP server, and Claude Code displays it in the `/` command list. The example below spells out the date format for `day`:

```python
@mcp.prompt()
def book_team_meeting(day: str) -> str:
    """Book the team meeting. Give the day as a date like 2027-03-01."""
```